Conversation history, tool results, skills, and memory stores cannot be kept from Anthropic by changing environment type in Claude Managed Agents (beta). The only category that moves is the content of the sandbox, the workspace where the agent runs commands. If Anthropic runs it as a cloud environment, its files and state are with Anthropic. If those files and the running processes remain on a worker program on your own infrastructure, you are using a self-hosted sandbox.